**I keep seeing `ANTHROPIC_WORK_SECRET` mentioned and I can't find a button anywhere to create one. How do I generate it, and what's it even for?**

There is nothing to generate. In Claude Managed Agents self-hosted sandboxes, your worker claims work items from Anthropic's queue, and Anthropic issues a `secret` on the claimed item. `ANTHROPIC_WORK_SECRET` is the environment variable that carries that value.

The secret is per session and does two jobs: it posts that session's events, and it reads and writes the memory stores attached to that session. Compare it with `ANTHROPIC_ENVIRONMENT_KEY`, which you do generate in the Console and which covers the work queue of a whole environment.